**What's Dxdocs in the Dx Devextreme plugin? What does it connect to?**

Dxdocs is one of the items included in Dx Devextreme, a Claude marketplace plugin made by DevExpress. It connects to api.devexpress.com. The plugin's listing shows Dxdocs under "What's included", separately from the skills, which have names such as devextreme-app-setup, devextreme-button, devextreme-chat, devextreme-checkbox, devextreme-datagrid and devextreme-datasource. Those skills help developers set up and use DevExtreme in Angular, React, Vue, jQuery and ASP.NET Core Controls, while Dxdocs is the included item described as connecting to api.devexpress.com.